`ClosedCaptionControllerEventListener` is the C++ caption listener in the Windows Meeting SDK captions example of the Zoom plugin for Claude (`partner-built/zoom-plugin` in Anthropic's `anthropics/knowledge-work-plugins` repository). It derives from `ZOOMSDK::IClosedCaptionControllerEvent`, and its `.cpp` file declares `using namespace ZOOMSDK;`. The constructor takes two callbacks, both defaulting to `nullptr` in the header, and stores them in `m_onTranscription` and `m_onCaption`.

```cpp
using namespace ZOOMSDK;

ClosedCaptionControllerEventListener::ClosedCaptionControllerEventListener(
    TranscriptionCallback onTranscription,
    CaptionCallback onCaption
) : m_onTranscription(onTranscription), m_onCaption(onCaption) {}
```